A Rust developer writes a walkthrough template for new teammates. It mentions the program's main file, and he would rather point to that file than copy its whole body into every response. The Model Context Protocol (MCP), version 2026-07-28, covers this with resource links in prompt messages, the messages that make up a server's template.

A prompt message MAY include a link to a resource, which supplies additional context or data without embedding the resource contents directly. The message returns a URI, and the client can fetch it:

```json
{
  "type": "resource_link",
  "uri": "file:///project/src/main.rs",
  "name": "main.rs",
  "description": "Primary application entry point",
  "mimeType": "text/x-rust"
}
```

The `type` is `resource_link`. In this example the `uri` locates the file, while `name`, `description` and `mimeType` say what lies behind it. The source code of `main.rs` stays out of the message.